**I've created my Cloud KMS key from the terminal. How do I let Anthropic use it without opening the Google Cloud console?**

Run `gcloud kms keys add-iam-policy-binding` twice, because Claude's customer-managed encryption keys (CMEK) setup gives Anthropic's service account two roles on the key. The first command grants encrypt and decrypt:

```bash
gcloud kms keys add-iam-policy-binding <your-key-name> \
  --project=<your-project-id> \
  --location=<region> \
  --keyring=<your-keyring-name> \
  --member="serviceAccount:anthropic-cmek-client-us@gcp-anthropic-cmek-clients.iam.gserviceaccount.com" \
  --role=roles/cloudkms.cryptoKeyEncrypterDecrypter
```

The second grants the viewer role:

```bash
gcloud kms keys add-iam-policy-binding <your-key-name> \
  --project=<your-project-id> \
  --location=<region> \
  --keyring=<your-keyring-name> \
  --member="serviceAccount:anthropic-cmek-client-us@gcp-anthropic-cmek-clients.iam.gserviceaccount.com" \
  --role=roles/cloudkms.viewer
```

Both commands are required, and they differ only in `--role`. Fill in your project ID, the key's location, the key ring name and the key name.